When an organization's LLM gateway sits in front of Amazon Bedrock, Google Cloud's Agent Platform, Microsoft Foundry, or the Claude Platform on AWS, Claude Code reaches it through a base URL variable tied to that provider, plus the provider's own variables. For the first two providers in that list, requests also change to the native format of the provider. The matching variables are, in the same order, `ANTHROPIC_BEDROCK_BASE_URL`, `ANTHROPIC_VERTEX_BASE_URL`, `ANTHROPIC_FOUNDRY_BASE_URL`, and `ANTHROPIC_AWS_BASE_URL`.